After twenty recorded customer interviews, a user researcher at a payments startup has a pile of call transcripts. He asks which recording-to-text services can connect to the assistant that his team uses for synthesizing research.

His team uses Anthropic's product-management plugin from the knowledge-work-plugins repository. The plugin's files call this kind of service `~~meeting transcription`, a placeholder for whichever such tool the user connects. One MCP server, the connector between the plugin and an outside tool, is included for the category, and it is Fireflies. The other options named are Gong, Dovetail and Otter.ai.

If his transcripts are in Fireflies, the included server is the match. If they are in Gong, Dovetail or Otter.ai, he would connect an MCP server for that product, because the plugin's workflows are written by category and any MCP server in the category works.